# Lab exercise: one conversation routed between Claude Opus 5 and Claude Fable 5.2

**Setup.** A Python router picks a model for each Messages API turn.

```python
everyday = "claude-opus-5"
hard_cases = "claude-fable-5-2"
```

The router can share its sizing logic across both IDs. Each model has a 1M token context window, a ceiling of 128k output tokens and a 512-token minimum for prompt caching. Mid-conversation system messages carry over to Claude Fable 5.2, and so do the restrictions on prefill and sampling parameters. Message and tool use patterns match.

Predict the outcome of each step before reading it.

**Step 1: three turns on Claude Opus 5, then a turn on Claude Fable 5.2.** The `thinking` blocks that hold the earlier reasoning are readable by Claude Fable 5.2, so the reasoning is kept.

**Step 2: route the next turn back to Claude Opus 5.** No error occurs. Claude Opus 5 cannot read blocks from Claude Fable 5.2, so the API strips them before the model receives the request and charges nothing for them. The turns after the switch proceed without that reasoning.

**Step 3: on Claude Fable 5.2, rewrite the first user message and resend the history.** Every thinking block after the rewritten message is now invalid, and sending one back produces a 400 error. Rebuilding `system` or `tools` between requests has the same effect, as does compacting the history on the client.

**Step 4: repeat step 3 with `prefix_mismatch_behavior` set to `"drop_block"`.** This setting governs invalidated blocks, and its default is `"error"`. With `"drop_block"`, the API discards the invalid block in place of returning the 400 error.